A bookkeeper at a small design studio opens the monthly statement and sees API charges far above anything the team remembers running. The developer who built their internal tool had pushed the project to a public GitHub repository a few weeks earlier, with the credential typed in plain text.

That credential was a Claude API key, the digital key that gives access to the Claude API. It behaves much like a credit card number: whoever obtains and uses it runs up charges on the owner's Claude Console account. Accidental exposure is one of the most frequent ways keys leak, typically when a developer commits a plaintext key to a public GitHub repository or enters it into a third-party tool. Either mistake can give strangers unauthorized access and let them abuse the account, so a Claude API key should never be committed to a repository in readable form.